An integrator connecting an agent to several third-party servers keeps a hand-written spreadsheet of what each one can report, which filters it accepts and what the data looks like. The spreadsheet goes stale, and subscriptions fail on wrong argument names.

With MCP Events, the Model Context Protocol's Beta extension for subscribing to upstream events, the client asks the server directly by calling `events/list`. Every event type in the response describes itself with four fields:

- `name` identifies the event type.
- `inputSchema` describes the arguments that a subscription accepts.
- `payloadSchema` describes the data that each event delivers.
- `delivery` lists the delivery modes it supports, a non-empty subset of poll, push and webhook.

The integrator's client can build subscription arguments from `inputSchema`, prepare to read incoming data according to `payloadSchema`, and choose a mode from `delivery`, which replaces the spreadsheet.